Players of a text adventure watch each scene crawl onto the screen. The game sends Claude Opus 5.5 the whole story so far, sometimes more than 200k tokens, and its creator would pay more for quicker narration but fears a surcharge on very long campaigns.

Fast mode fits the live scenes. It provides up to 2.5x higher output tokens per second at premium pricing: $8 input and $40 output per million tokens on Claude Opus 5.5, against $4 and $20 at standard rates. Those prices apply across the full context window, including requests over 200k input tokens, so late-campaign scenes have the same per-token rate as early ones.

Fast mode is not available with the Batch API, the discounted asynchronous option. Background lore generated in bulk can go through the Batch API, but without fast mode. Platform availability of fast mode is listed per model.